**Drafting an internal how-to for enabling the Compliance API on Claude Enterprise. Is "primary owner, claude.ai settings" always the right instruction?**

Not always; your how-to needs a branch for Centralized Management.

- **Parent organization not enrolled:** the primary owner enables the Compliance API on the claude.ai API settings page, `claude.ai/admin-settings/api-access` (**API** under **Organization settings**).
- **Parent organization enrolled in Centralized Management:** a parent organization owner enables it on the API keys page of admin.claude.com, `admin.claude.com/api-keys`, instead.

Both the role and the site change between the two cases, so have readers check the parent's enrollment first. In either case, enablement happens at the parent organization level and reaches every linked organization.